# Troubleshooting: cache misses or a 400 error after rewriting a Claude system prompt

**Symptoms.** An application on the Claude Messages API uses prompt caching, which reuses a matching prompt prefix across requests. Midway through a conversation, it rewrites the top-level system prompt to add a rule. The next request either reuses less of the cache or fails with a 400 error.

**Confirm the miss.** Inspect `usage` in the response, or the `message_start` event if you stream. Three fields track cache performance: `cache_creation_input_tokens`, `cache_read_input_tokens` and `input_tokens`. The first two matter most here:

- `cache_read_input_tokens` is the number of tokens this request retrieved from the cache. They sit before the breakpoint, the end of the cached prefix, and were already stored.
- `cache_creation_input_tokens` is the number of tokens written when creating a new entry. They also sit before the breakpoint but are being stored now.

Fewer reads together with more writes indicate that content is being cached again instead of reused.

**Cause of the miss.** The rewritten system prompt no longer matches the cached prefix, so the system and message caches are invalidated.

**Cause of the 400.** On Claude models with preserved thinking, a request that sends thinking blocks (Claude's earlier reasoning) back can be rejected with a 400 error if the system prompt, the tools, or an earlier message was edited.

**Fix.** Keep the tools and top-level system prompt identical to what the conversation started with. On a model that supports mid-conversation system messages, append a `{"role": "system"}` message to `messages` and write the new rule as its text. Claude Sonnet 5 does not offer these messages.